**Q: commerce-agents: how do I open the staff side instead of the shop, and which ports?**

In the anthropics/commerce-agents repository, `scripts/run_demo.py` starts a vertical's storefront by default. Add `--merchant` to start the merchant portal instead, or `--all` to start both:

```bash
python scripts/run_demo.py retail --merchant
python scripts/run_demo.py retail --all
```

Each of the four verticals has its own pair of ports. For `retail`, the storefront is on :3000 and the portal on :3100. The `travel` vertical uses :3001 and :3101, `telecom` uses :3002 and :3102, and `entertainment` uses :3003 and :3103. Each vertical's README lists prompts to try on both surfaces.